**So I can create folders for Zoom Rooms digital signage content through the API, then edit or remove them later?**

That's right. In the Zoom Rooms Content API, `POST /rooms/content/digital_signage/folders` adds a digital signage content folder (operation ID `Addadigitalsignagecontentfolder`). An existing folder is addressed by its `folderId`:

```
GET    /rooms/content/digital_signage/folders/{folderId}   # Getdigitalsignagecontentfolderdetails
PATCH  /rooms/content/digital_signage/folders/{folderId}   # Updateadigitalsignagecontentfolder
DELETE /rooms/content/digital_signage/folders/{folderId}   # Deleteadigitalsignagecontentfolder
```

`GET` retrieves the folder, `PATCH` updates it, and `DELETE` removes it. These four operations come from the Rooms endpoint inventory in the Zoom plugin for Claude, and their paths are relative to `https://api.zoom.us/v2`. Background image folders are separate and sit under `/rooms/content/background/folders`.